For a language-learning app's repository, a developer needs Claude to have one tool that takes minutes and one that returns instantly, and wonders how the two declarations differ. In Anthropic's Python async tool loop example for the Claude Messages API, both are ordinary tool definitions, and the loop decides which one runs in the background. The slow `run_tests` mentions its duration in the description and requires a string `package`. The quick `list_packages` takes no input and is answered right away.

```python
{
    "name": "run_tests",
    "description": "Run the test suite of one package. A run takes minutes.",
    "input_schema": {
        "type": "object",
        "properties": {
            "package": {"type": "string", "description": "The name of the package"}
        },
        "required": ["package"],
    },
},
{
    "name": "list_packages",
    "description": "List the packages in the repository.",
    "input_schema": {"type": "object", "properties": {}},
},
```

The wait tool follows them as the last entry of `tools`.